Getting the next page of an organization's invites from the Claude API takes the ID at the end of the current page, passed as the `after_id` query parameter. That ID is supplied in the response as `last_id`. Going back a page works in mirror image: the ID at the start of the current page, supplied as `first_id`, is passed as `before_id`. Both pairings apply to List Invites, `GET /v1/organizations/invites`, in the beta organization API.